Testers of a nonprofit's volunteer portal complain that the sign-in pop-up in the embedded meeting feels cramped. Deshawn, who volunteers as its developer, looks for a way to enlarge it.

In the Zoom Meeting SDK Web Client View, the option is `loginWindow` in `ZoomMtg.init()`, an object that sets the login popup size and defaults to `{width: 400, height: 380}`:

```javascript
ZoomMtg.init({
  leaveUrl: '/meeting-ended',
  loginWindow: {width: 600, height: 500}
});
```

The Zoom plugin's Client View skill groups it with other non-boolean advanced options. `helper` is the path to helper.html and defaults to `''`. `externalLinkPage` names the page for external links. `webEndpoint` is for ZFG environments. `meetingInfo` is an array of strings naming the meeting info to display. `inviteUrlFormat` sets a custom invite URL format and defaults to `''`.